**Google Cloud and Box as managed MCP servers**

Google Cloud and Box are two managed MCP servers in Claude Desktop that need both an OAuth client registered by the administrator and that client's secret. For this kind of server, set the entry's **OAuth** menu to **Bring your own client** and register a client with redirect URI `http://127.0.0.1:53280/callback`. Then fill in **Client ID** and **Authorization server**, and supply the secret in **Client secret** or **Client secret helper script**.